**Got a snippet for catching HTTP errors in a workshop tool?**

The Claude Agent SDK workshop uses this Python pattern inside an `@tool` handler that calls an HTTP API, where `client` is an `httpx.AsyncClient`:

```python
try:
    resp = await client.get(...)
    resp.raise_for_status()
except httpx.HTTPError as e:
    return _text_result(f"Search failed: {e}. Try a different query.")
```

Both the request and the `raise_for_status()` check sit inside the `try` block, and the `except` clause catches `httpx.HTTPError`. The handler then returns the failure as ordinary text through `_text_result`, the workshop's helper for building a tool result. The message includes the error itself and a suggested next step. Returning text matters because the agent crashes on an uncaught exception but can work with a readable error.